Someone who opens the Claude mobile app may find that sign-up will not go through, or that an existing Claude account cannot be signed in to, with an age-related message shown instead. Already having an account does not rule this out, since both new registrations and sign-ins can be stopped. The cause is the minimum age requirement access restriction, which upholds Anthropic's rule that users be 18 or older.